Priya, a support-operations analyst, came to the "Picking the Right Model" workshop at Code with Claude without an evaluation suite of her own. She installed Sierra's τ-bench, a benchmark for agentic tool use, and her one-task trial run exited cleanly and printed the `Agent Performance Metrics` panel. She wants to know what to do now.

The workshop's τ-bench setup guide, `TAU_BENCH_SETUP.md`, answers this directly. Once the smoke test passes, she opens Claude Code in the `tau2-bench` directory, the folder holding her clone of `sierra-research/tau2-bench`, and asks it to run the `eval-audit-and-sweep` skill. That skill is the workshop's tool for auditing an eval and then sweeping it across models and inference parameters. The smoke test comes first because it confirms the wiring works. Its `Average Reward` can be 0.0 or 1.0, and either value is fine for moving on.